# How Bash sandboxing limits network access in Claude Code

When Bash sandboxing is on in Claude Code, the shell commands that Claude runs execute inside a sandbox. The sandbox restricts two things: the places a command can write to, and the hosts it can reach. A host is a website or a server.

A sandboxed command that fails to connect to a host raises two separate questions. The first is whether you allowed that host. The second is whether the program the command runs uses the sandbox network proxy at all. Allowing the host settles only the first question.

Some programs are fixed by running them unsandboxed instead:

- `ssh`, `dig`, or a database client that reports `Network is unreachable`, `Could not resolve host`, or `Operation not permitted`.
- `gh`, `gcloud`, or `terraform` when TLS verification fails on macOS.
- `docker`, when its commands fail in the sandbox.

The `sandbox.excludedCommands` setting holds patterns, and a command that matches one of them can run unsandboxed. Such a command is no longer limited in where it writes or what it contacts. It has the same access to files and hosts that you have yourself. For that reason, each pattern in `sandbox.excludedCommands` should be narrow, covering the specific command that needs to leave the sandbox and not a wide family of commands around it.